**`/etc/claude-code/.claude/skills/` on a Linux SSH host**

The `/etc/claude-code/.claude/skills/` directory on a Linux SSH host is where an administrator places skills that every user of that host should have in Claude Desktop SSH remote sessions. Each skill gets a folder named after it that holds its `SKILL.md` file:

```
/etc/claude-code/.claude/skills/<skill-name>/SKILL.md
```

Put these files on the host, not on users' devices.